`bootstrapHeaders`, `bootstrapHeadersHelper` and `trustBootstrapDelivery` are all labeled MDM only in Claude Desktop on third-party (3P) deployments. An administrator can set them in an MDM (device management) profile or in the local configuration file. Claude Desktop ignores them when they appear in the response of a bootstrap server, the endpoint that returns a per-user JSON config overlay. They are also not available in the Enterprise Admin Console, so the console's hosted configuration can't hold them.